**We're writing a checklist for adding Anthropic organizations as new teams come on board. Does zero data retention need its own line item, or does it carry over?**

Give it its own line. Zero data retention (ZDR) is enabled for each organization separately on the Claude API, Claude Platform on AWS, and Claude Models on Google Cloud (Anthropic managed). Sharing an account with an organization that already has ZDR gives a new organization nothing automatically. Your Anthropic account team must enable ZDR for every new organization, so the checklist step is a request to that team. If your account has three organizations with ZDR and you create a fourth, the fourth is without ZDR until the account team turns it on.